Matching candidates to open roles through plain-language requests in Claude is one of the tasks a recruiter can carry out with a plugin from the Claude marketplace. Searching and adding candidates, along with creating and reviewing jobs, work the same way. The plugin that handles these tasks is Manatal, which connects Manatal's recruiting data to Claude.